An engineering lead runs an internal tool that drafts release notes for his colleagues. It uses an older Claude model with a setup where prompts are not stored, and he has put off moving to Claude Fable 5.1 because he expects to lose that setup.

A transitional arrangement may fit. Eligible customers receive the option to use zero data retention (ZDR) with Claude Fable 5.2, Fable 5.1, and Fable 5 for their own internal business applications. Otherwise these Covered Models, which Anthropic designates for additional safeguards, retain prompts and completions for at least 30 days by default.

The option lasts for a limited time. It is intended as a transition to Enterprise Frontier Safeguards (EFS), which combines automated safety monitoring with optional customer-controlled storage of retained monitoring data. Anthropic may modify or withdraw it. His company can request consideration at https://claude.com/form/enterprise-frontier-safeguards.